**The sample response for Claude's chat project usage shows `user_id` and RBAC group fields, but my rows have none. Is something broken?**

Probably not, because those three fields are optional and depend on `group_by[]`, the parameter that breaks projects out per member or per RBAC group. On `GET /v1/organizations/analytics/apps/chat/projects` (Claude Enterprise plan, `read:analytics` key):

- `user_id` is present only with `group_by[]=user_id`.
- `rbac_group_id` is present only with `group_by[]=rbac_group_id`.
- `rbac_group_name` accompanies `rbac_group_id` when name resolution is available. It is null if the group was deleted or its name couldn't be resolved, so treat the ID as the stable key.

Rows grouped by `rbac_group_id` can sum above org-level totals, since a user counts toward every group held during each covered UTC day.